**Passing the agent ID when sending a prompt**

*I figured a prompt is addressed to the agent, so I've been hunting under `client.Beta.Agents` for somewhere to put it. Am I in the wrong place? This is Claude Managed Agents with the Anthropic Go SDK.*

You are. A user message is an event, and its destination is a session, identified by the session ID. The method is `client.Beta.Sessions.Events.Send`. Each item in `Events` is an `anthropic.BetaManagedAgentsEventParamsUnion`, a union struct in which you fill one variant. For a user message, that variant is `OfUserMessage`:

```go
_, err = client.Beta.Sessions.Events.Send(ctx, session.ID, anthropic.BetaSessionEventSendParams{
    Events: []anthropic.BetaManagedAgentsEventParamsUnion{{
        OfUserMessage: &anthropic.BetaManagedAgentsUserMessageEventParams{
            Content: []anthropic.BetaManagedAgentsUserMessageEventParamsContentUnion{{
                OfText: &anthropic.BetaManagedAgentsTextBlockParam{Text: "Explain the retry logic"},
            }},
        },
    }},
})
if err != nil {
    panic(err)
}
```

The agent ID was already supplied when the session was created with `client.Beta.Sessions.New`.